The creator live session app appears as scenario 2 in "Android High-Level Scenarios," part of the video-sdk skill in the partner-built Zoom plugin for Claude. Two features define this Zoom Video SDK scenario. First, the host and co-host have moderation controls, which come with a hand-raise queue. Second, updates to participant tiles are event-driven. The plugin is published in Anthropic's knowledge-work-plugins GitHub repository.